Hannah answers help desk tickets for organizations that use Claude, and a colleague asks her a simple question: if nobody has touched the setting, can members get in from the phone apps or not?

For most organizations they can. The Mobile app restriction setting, which Owners on Claude Team and Enterprise plans use to control access from the Claude mobile apps, starts at No restriction.

There is one exception. Organizations that enable HIPAA for the first time starting December 2 start at Block all mobile apps instead. Both parts of that condition matter: it must be the first time the organization enables HIPAA, and it must happen starting December 2.

So Hannah's answer depends on which group the organization is in. The current value appears in the Mobile app restriction menu in Organization settings.